**Q: Am I right that listing the memories in a store on Bedrock uses the same URL as creating one, just with a different HTTP method?**

Yes. In the Memories (Amazon Bedrock) beta API, the List Memories operation is a GET request to the same path that Create a Memory uses with POST:

```
GET /anthropic/v1/memory_stores/{memory_store_id}/memories
```

The `{memory_store_id}` placeholder names the memory store whose memories are listed. Since both operations share `/anthropic/v1/memory_stores/{memory_store_id}/memories`, the HTTP method is what separates them: GET lists the memories in the store, and POST creates a memory there.